**I pinned an agent to US inference while experimenting and now want it gone. Is there an "unpin" call in the Managed Agents Python SDK?**

You remove it with an ordinary update to the agent's `model` object. In Claude Managed Agents (beta), a `model` you supply replaces the stored object as a whole, so sending it without `inference_geo` clears the pin:

```python
updated_agent = client.beta.agents.update(
    agent.id,
    version=agent.version,
    model={"id": "claude-opus-5-6"},
)
```

To change the pin instead, include the new value, as in `{"id": "claude-opus-5-6", "inference_geo": "global"}`.

The same rule can remove a pin by accident. Any update that sends `model` and omits `inference_geo` clears it, whatever the update was meant to do, so repeat the field when you want it kept. The only `model` field that survives omission is `effort`, and only while the model `id` is unchanged.